Paying for a standard Claude API account is done with a major credit card. When a developer needs to manage the payment methods on the account, or to purchase more credits, both tasks are handled in a single place. That place is the Billing page in the Claude Console, found at `platform.claude.com/spending/billing`.